**I want my terminal UI to print "summarizing..." and then "done" when Claude compacts context in the middle of a stream. What do I hook into?**

Watch two events. With threshold compaction (Claude Messages API, beta `compact-2026-01-12`), a `content_block_start` whose block type is `"compaction"` means compaction started, while `"text"` marks a text response. A delta of type `"compaction_delta"` means the complete summary has arrived. In Python:

```python
with client.beta.messages.stream(
    betas=["compact-2026-01-12"],
    model="claude-opus-5-6",
    max_tokens=16000,
    messages=messages,
    context_management={"edits": [{"type": "compact_20260112"}]},
) as stream:
    for event in stream:
        if event.type == "content_block_start":
            if event.content_block.type == "compaction":
                print("summarizing...")
        elif event.type == "content_block_delta":
            if event.delta.type == "compaction_delta":
                print("done")
```

The summary is delivered in one delta, so no partial progress appears between those two lines.